A backend engineer is asked what her server has to provide so that a colleague's Android app can put users into a live video room. She also needs to know which secrets stay with her and what the app must have ready before it connects.

The Video SDK Android runbook in the partner-built Zoom plugin, from Anthropic's `anthropics/knowledge-work-plugins` repository, answers this under "Confirm Required Credentials." The Video SDK app credentials, the SDK Key and Secret, are stored server-side. The session JWT token, which is obtained before the app joins, is generated by the backend. The session fields `sessionName`, `userName` and role type must be resolved before the join.

So she keeps the Key and Secret on the server and issues the token there, and the two of them settle the three fields first. The runbook's decision tree links an immediate join failure to an invalid or expired token or a session field mismatch.